A senior developer faces a build too large for one afternoon and asks whether agents could work on it while the team sleeps. League, a healthcare company, does this with Swarm, its internal orchestration tool. Anthropic's Claude Enterprise case study says League's engineers turn to Swarm for larger builds and overnight autonomous coding sessions. A lead agent breaks the work down and spawns a team of agents, which execute the pieces in parallel overnight. An engineer reviews the work the next morning. The case study describes Swarm's foundation in two ways: its summary calls it built on Claude Code, while its narrative calls it built on the Claude Platform. Either way, Swarm is League's own internal tool.